When asked to explain what drove Apple's net sales changes from pages holding nothing but a Statement of Operations, a Balance Sheet and Cash Flows, Claude Haiku 5.5 declined to supply drivers. It filled the Key Contributors to Changes in Net Sales part of its Q4 FY23 report with "Not reported in this document" and described the pages as condensed consolidated financial statements only. This response is recorded in the sample output of "Using Haiku as a sub-agent", a recipe in the Claude Cookbook.